**For an inline issuer on Anthropic, do I paste in the whole response from SPIRE's `/keys` endpoint and drop the URL field?**

Neither. Fetch the JSON Web Key Set (JWKS) from the SPIRE OIDC Discovery Provider:

```bash
curl https://oidc-discovery.prod.example.com/keys
```

Take the contents of the returned `keys` array and register the federation issuer with `"jwks": {"type": "inline", "keys": [...]}`. The issuer keeps its `issuer_url`, though in `inline` mode Anthropic never tries to reach that address. Its only use is a comparison with the `iss` claim of each JWT-SVID, the signed token a SPIRE workload presents to the Claude API's token exchange. Watch what stays in the array afterward, since any stale key left in an inline JWKS remains trusted indefinitely.